**How long is onboarding with Wonda versus a human coach?**

Ten minutes, against 30 to 60 minutes. Wonda, the Claude-powered AI coach that Wondr Health built with Blank Metal, delivers onboarding for Wondr's weight management program as a 10-minute conversation. The same step historically took a human coach between 30 and 60 minutes. According to Anthropic's customer story, the shorter onboarding lets participants get to human coaching more efficiently. Wonda handles that first interaction and then leads the participant on to a human coach, whose role it extends rather than replaces.